# Questions about Claude Desktop's Manual-mode command review on Claude Platform on AWS

In Claude Desktop 19.39161.1 or later, a Claude tab session in **Manual** mode asks the inference provider to review Claude's shell commands and the sub-agents that Claude starts. The answers below apply to Claude Desktop on 3P when that provider is Claude Platform on AWS.

**Does the review cover scheduled tasks?**
Yes. A scheduled task's runs are included, and so is a chat where advanced file analysis is on.

**A command didn't run, and Claude never asked for approval. Is that expected?**
It is when the review flagged the command. A flagged command doesn't run, and Claude doesn't put the question to the user.

**What does the provider learn about the session?**
Each request describes the session, with details such as a user name and folder paths.

**Who is the provider in this setup?**
Claude Platform on AWS is operated by Anthropic and billed through the organization's AWS account. Users' conversations are sent to Anthropic. An organization that needs AWS to be the sole data processor should use Amazon Bedrock.

**Turns in the Claude tab are failing, and requests go through the organization's own proxy. What should be checked?**
Find out whether the proxy refuses requests that ask for the review, because that refusal can make Claude tab turns fail. The proxy should forward every request to Claude Platform on AWS without changing it.